Owen, an infrastructure engineer, supports two Zoom projects: an internal automation job and a customer-facing web app. Both teams have asked him where their Zoom tokens should be kept, and whether losing them on a restart matters.

The Zoom plugin for Claude, in Anthropic's knowledge-work-plugins repository, has an OAuth flows guide that lists a storage choice for each flow. Tokens from Server-to-Server (S2S) OAuth and the Chatbot flow go in Redis as ephemeral storage. Tokens from User OAuth and Device Flow go in a database as persistent storage.

The split follows the rest of the guide's comparison. The Redis flows have no refresh token and simply request a new token after 1 hour, while the database flows hold per-user refresh tokens that commonly last about 90 days. Owen gives the S2S job Redis and the User OAuth app a database.